**Confirming that Okta sign-in to Claude works**

To find out whether a newly configured Okta connection to Claude works, an admin asks a test user to go through single sign-on (SSO) and checks that the person ends up in the organization's workspace. Organizations that turned on SCIM, the automatic provisioning offered to Enterprise plans and eligible Console organizations, have a further thing to confirm: that people were created in Claude. The provisioning logs show this. These checks form the Verify step of Okta SSO setup for Claude.